**HTTP 407 when Claude Code reads an artifact**

*Question:* Getting `artifact content fetch failed (proxy refused the connection: HTTP 407)` in Claude Code. Fix?

*Answer:* A 407 here means your proxy requires credentials and didn't get them. Claude Code asked the proxy set in `HTTPS_PROXY` (or a related proxy variable) to open a tunnel to `*.frame.claudeusercontent.com`, the host that serves artifact content, and the proxy turned the request down for lack of authentication. Put the credentials in the proxy URL itself, which is basic authentication. The status is the proxy's reply, and nothing reached the artifact host, so the change belongs in your proxy variable.